`pulse_compute.py` is the compute engine of the morning-plant-pulse skill in Anthropic's Claude for Manufacturing plugin, a reference implementation that is not actively maintained. It sits in the skill's `scripts` folder, uses only standard-library Python, and runs once per pulse. The script reads the plant's export folder, which may hold CSV files or XLSX workbooks with one table per sheet, and recognises each file by its header. It then computes every figure printed on the Operations page. The page code does no arithmetic of its own; it only selects and formats.